**What an MCP server may ask for in an input-required response**

Three kinds of request object can be placed in front of a client when an MCP server (2026-07-28 specification) needs more input: `ElicitRequest`, `CreateMessageRequest` and `ListRootsRequest`. No other type is permitted. The server labels each one with an identifier of its own choosing, such as `github_login` or `capital_of_france`, and no identifier may repeat within the scope of the request. These labeled requests make up the optional `inputRequests` map of an `InputRequiredResult` in Multi Round-Trip Requests (MRTR).